**Third-party tokens in Managed Agents**

A third-party token that an agent on Claude Managed Agents (beta) needs should be fetched by your own application and then stored in the vault, where secrets are kept. The alternative is to store a secret and let sandbox code exchange it for a token, which exposes the result. A token that code in the sandbox fetches with a stored secret comes back unredacted, so the code sees its real value.